An engineering director likes the idea of an AI teammate shipping fixes to a minor internal app without review, yet the same freedom in her product channels would be unacceptable. She wonders whether it has to be all or nothing.

Tennr drew the line channel by channel with Claude Tag (beta), which brings Claude into Slack. Anthropic's September 2026 article said rollout was quick because Tennr only allows protected health information (PHI) in a limited set of private channels, and per-channel scoping made approval easy. Abe Griffiths, Tennr's VP of Business Operations and Strategy, said, "In the offer tool channel, we want Claude to be proactive: fix problems, modify code, skip PR reviews, and ship." He called that posture wrong for a Product or Eng channel. Scoping, he said, gave Claude "real autonomy where it's low risk without granting it everywhere."